**Keeping a MongoDB connection string away from a Claude Managed Agent**

A Claude Managed Agent can work with MongoDB Atlas data while `MONGO_URI` stays out of both its context and its sandbox. The Claude Cookbook fraud review example achieves this by splitting the work: Anthropic runs the agent loop and the sandbox, and the developer's Python application owns the data path. Every query and write is `pymongo` code running in that application's process, triggered when the agent asks for it by name. The mechanism is the custom tool (`"type": "custom"`) backed by a host-side handler.